**How defenders were to gain safeguarded access to Claude Mythos**

Widening safeguarded access to Claude Mythos was one of the goals Anthropic set out on August 21, 2026. The company said the change would arrive over the following weeks and would come by evolving an existing program, which until then had offered accepted organizations access to dual-use capabilities on Opus and Sonnet models. That program is the Cyber Verification Program.